**Q: What should `messages` look like on the very next Claude API request once I'm holding a `compaction` block?**

That request "adopts" the block returned by on-demand compaction (beta `compact-2026-09-04`). Take the messages you sent to the compaction request, exactly those, off the front of the history. Then put the signed summary block first, as an `assistant` message of its own. In Python:

```python
kept = history[len(compacted_messages):]
messages = [{"role": "assistant", "content": [compaction_block]}] + kept
```

Here `compacted_messages` is the list that the compaction request carried. The API also accepts a second placement, with the block as the first content block of the first kept message. Whichever you choose, send the `compact-2026-09-04` beta header on this request and on every later one that carries the block.